A Claude Tag Bundle can grant Claude access to GitHub repositories, and that access applies wherever the Bundle is attached in Slack. The Claude Tag API, a beta available only to Claude Enterprise organizations, exposes a Bundle's repositories for reading and replacing. An administrator's own systems can therefore manage which code Claude works with for each team in Slack.